**Seeing which tools an MCP server returned**

To log what a newly attached MCP connector server offers, read the start of the Claude Messages API response. With the beta for adding servers mid-conversation, each server whose tool list the API fetched is reported there in its own block, giving the server's name in `mcp_server_name` and its tools in `tools`. These blocks have the type `mcp_tool_listing`. Since they come first, parsing code should test every block's `type` and avoid assuming anything about `content[0]`. The Python below runs on a `response` from `client.beta.messages.create`.

```python
for block in response.content:
    if block.type == "mcp_tool_listing":
        print(block.mcp_server_name, [tool.name for tool in block.tools])
    elif block.type == "text":
        print(block.text)
```